**Q: I was hoping to point a dashboard at the Sealed Safety Data after it lands in our Cloud Storage bucket. Will that work, and what does setup involve?**

The dashboard won't work, because your team can't read Sealed Safety Data. With Enterprise Frontier Safeguards (in beta), customer-owned storage on Google Cloud Storage keeps a workspace's Sealed Safety Data in a bucket in your own cloud account, but hosting the bucket doesn't make that data readable to you.

Setup has three parts:

1. Check your Google Cloud organization policies.
2. Create and test the bucket.
3. Use the Cloud Storage bucket in a workspace.

The bucket is created with Terraform, then connected in the Claude Console or, with the Admin API, registered first and activated afterward.